**`--drain-grace-sec` behind a self-hosted Agent Proxy**

`--drain-grace-sec`, set above its default of `0`, lets one Claude Code self-hosted runner serve further sessions from the same owner. Behind a self-hosted Agent Proxy, at `--capacity 1` and without `--use-anthropic-git-proxy`, this has a cost. When the next session starts, the runner deletes an HTTPS clone in `--base-dir`, including untracked files and a clone you supplied, then clones again through the proxy. Have sessions push their work before they end. To keep your clone, move it outside `--base-dir` and pass its path to `--repository-folder`. Self-hosted environments are in public beta on Team and Enterprise plans.